**Surely the 2026-10-21 changes don't reach analytics? We only read reports.**

My team pulls activity summaries and per-user numbers from the Claude Enterprise Analytics API and never sends a prompt. I was going to skip the migration review.

**Answer:** Read-only clients are affected, because two response fields lose their old names in API version `2026-10-21`:

| Where | Old | New |
| --- | --- | --- |
| Activity summaries | `summaries` | `data` |
| Per-user usage and cost reports | `actor.email` | `actor.email_address` |

The old names are absent from responses, so a loop over `summaries` or a join on `actor.email` stops finding values. Change both reads and ship them together with the version upgrade.